**Routing Profiles tag in the Zoom Contact Center API**

Routing Profiles is a tag of the Zoom Contact Center API with 10 operations, as listed by the partner-built Zoom plugin in anthropics/knowledge-work-plugins. The operations cover two profile types, agent routing profiles and consumer routing profiles. Each type has the same five actions: list, create, get, update and delete. Updates use the PATCH method for both types.